**Degraded `sandbox.credentials` entries in Claude Code managed settings**

`sandbox.credentials` declares the files and environment variables that Claude Code protects from sandboxed commands. An entry in managed settings (the settings an organization deploys) can fail validation while its `path` or `name` is valid and its `mode` is `mask` or `deny`. Claude Code degrades such an entry to `deny` until someone fixes it. An `extract` pattern with no capturing group is one cause. A degraded entry in `files` locks `filesystem.disabled` just as an explicit `deny` entry would, and it goes unenforced if managed settings turn filesystem isolation off.